**Changing a Desktop scheduled task after creating it**

After a scheduled task exists in Claude Code Desktop, some settings can still be adjusted. Desktop fills in a **Description** from the instructions, and that text can be replaced. The schedule can move to **Manual** or **Custom**, and **Worktree** can be selected for a task whose folder is a Git repository. To reach these controls, click the pencil icon on the task's detail page, which brings up the **Edit** form.